**After a user signs in with OAuth, where does a cloud-hosted agent keep the tokens? Do I have to build my own secret store?**

Not with Claude Managed Agents. Its vaults feature lets a cloud-hosted agent hold and reuse OAuth tokens at runtime. As Anthropic described it on April 22, 2026, you register a user's OAuth tokens once and reference the vault by ID when creating a session. The platform then injects the right credentials into each Model Context Protocol (MCP) connection and refreshes them on your behalf. There is no secret store to build and no tokens to pass around on each call.